# How to send a URL mode elicitation from an MCP server

URL mode elicitation in the Model Context Protocol (MCP), specification 2026-07-28, has the user open an external URL to complete an interaction outside the MCP client. The mode's design may change in future protocol revisions, and a server must send it only to clients that support it.

**1. Confirm the purpose.** Use URL mode when your server needs sensitive information, or authorization from a third party, on behalf of the user. Do not use it to authorize the MCP client's own access to your server, since MCP authorization handles that.

**2. Supply the required parameters.**

| Parameter | Requirement |
| - | - |
| `mode` | MUST be `"url"` |
| `message` | MUST be present, as human-readable text explaining why the interaction is needed |
| `url` | MUST be a string containing a valid URL, the one the user should navigate to |

**3. Build the request.** This one asks for an API key:

```json
{
  "method": "elicitation/create",
  "params": {
    "mode": "url",
    "url": "https://mcp.example.com/ui/set_api_key",
    "message": "Please provide your API key to continue."
  }
}
```

An OAuth authorization flow or a payment flow uses an identical shape. Swap in a different URL and message, and leave the rest as it is.

**4. Read the client result correctly.** When the user agrees, the client returns:

```json
{
  "action": "accept"
}
```

Treat this as consent to the interaction. The user may not have entered the API key yet, because `accept` does not mean the interaction is complete. That step takes place out of band, and the client is not directly informed of how it ends.